**Troubleshooting checklist: a project document deletion script**

Use this list when a script that calls Delete project document, an endpoint of the Claude API's Compliance API, does not look right. Test changes with care, because a successful call hard-deletes the project document permanently. Start by comparing the script's request with the reference curl pattern:

```bash
curl https://api.anthropic.com/v1/compliance/apps/projects/documents/$DOCUMENT_ID \
    -X DELETE \
    -H 'anthropic-version: 2026-10-21' \
    -H "Authorization: Bearer $ANTHROPIC_COMPLIANCE_API_KEY"
```

**Is the method set?** The endpoint is called with DELETE. In curl, `-X DELETE` supplies it.

**Is an absent `x-api-key` header the problem?** The endpoint lists `x-api-key` as an optional string, next to the `anthropic-version` string header. The reference command above has no `x-api-key` and carries the compliance API key in `Authorization` instead.

**Are the shell variables filled in?** An empty `DOCUMENT_ID` leaves the URL with no document ID at the end, and an empty `ANTHROPIC_COMPLIANCE_API_KEY` leaves the bearer token blank.

**Why does the same ID show up twice in the output?** That is expected. A 200 response has this shape, shown with placeholder IDs:

```json
{
  "id": "id",
  "claude_project_document_id": "claude_project_document_id",
  "type": "claude_project_document_deleted"
}
```

In a real response, `id` and `claude_project_document_id` always match. The `id` field is deprecated, so the script should read `claude_project_document_id`.

**How can the script tell that the deletion happened?** It can look at `type`, where the fixed string `"claude_project_document_deleted"` confirms it.